**Comparison: the top and bottom of the access ladder**

In Anthropic's Claude for Manufacturing plugin, the custom-connector skill picks the highest working rung of a seven-tier ladder for reaching a plant's system. The two ends of that ladder produce very different work.

| | Tiers 1–2 | Tier 7 |
|---|---|---|
| Path | Existing vendor MCP server (1) or community MCP server (2) | Scheduled export |
| Output | Setup instructions, and nothing is built | An export specification |
| Reader | The customer's admin | The customer's IT department |
| Skill's view | Its most common and most valuable output; a setup task, not engineering | Must be usable as-is, with no follow-up call |

A Tier 7 specification is more detailed by necessity. It lists exact fields with their types and units, then format, encoding, naming convention, landing path, cadence, and what to do about records that arrive late or get corrected.

Several situations push a customer from the top toward the bottom. A vendor MCP may exist yet be excluded from the customer's plan tier; Claude then describes what upgrading unlocks, so the customer can weigh the cost, and drops to the next viable tier. A license without API access leaves Tier 4 (read-only database view), Tier 5 (Zapier bridge) or Tier 7, and Claude states what an API license would add. An on-prem system that sits behind a firewall and cannot be reached from outside goes to Tier 7, without assuming a VPN the customer never agreed to. Genuinely undocumented homegrown software lands at Tier 4 or 7, where the customer's own developer is expected to be the only dependable source of truth.